**New to the Compliance API here. Our finance lead asked whether we can see when someone changes how the org pays. Can we?**

You can, through two activity types returned by `GET /v1/compliance/activities`. `payment_method_removed` means that a saved payment method was removed from the organization. `payment_method_updated` means that the organization's default payment method was updated. Both carry an `actor` identifying who or what performed the action, along with optional `id`, `created_at`, `organization_id` and `organization_uuid` fields. To pull just these, filter with `activity_types[]`, which can't be combined with `exclude_activity_types[]`:

```
GET /v1/compliance/activities?activity_types[]=payment_method_removed&activity_types[]=payment_method_updated
```

Keep paging until `has_more` is `false`.